`/pipeline-review` is a skill that comes with the Sales plugin for Claude Cowork. Its job is to analyze the health of a sales pipeline. Running it does three things: it prioritizes the deals, it flags risks, and it produces a weekly action plan. It is one of the plugin's forecast-hygiene skills. If an admin manages plugins, the Sales plugin that contains it might not be available yet.